**What a repeated approval does to a Linked billing connection**

In Linked billing, a beta feature of Claude Platform OAuth apps, a *connection* ties a customer's Claude organization to one of your user profiles so that you can bill Claude API requests to that customer. The customer approves your app, and your back end trades the resulting code for a connection ID and OAuth tokens in a step called the *code exchange*. A connection has *scopes*: `billing:attribution`, alone or together with `offline_access`.

A customer *approves again* when you send them through approval for a profile that is already connected. The result of the code exchange is then decided by comparing two things: the scopes that the connection holds and the scopes in the new approval. There are three cases.

In the first, both are `billing:attribution`. The exchange hands back the connection ID that you already had, along with a fresh access token. The token is the value to store.

In the second, both are `billing:attribution offline_access`. The exchange answers with `invalid_grant` and leaves the connection untouched. Repeating the approval is therefore no way to obtain new OAuth tokens here. To get them, unlink the customer and have the customer link once more.

In the third, the scopes differ, as when `offline_access` is added to a connection that held only `billing:attribution`. The exchange ends the earlier connection together with its OAuth tokens, and it creates a replacement under a new ID. Both the new connection ID and the new OAuth tokens have to be saved.

Only the third case changes the connection ID, and only the second returns an error while the connection remains in place.